**Q: I want my Claude Code plugin to stop edits to certain protected files, no exceptions. Should I write a skill that says "never edit these"?**

Use a hook for that. A skill is a set of instructions that Claude can load when the skill's description matches the task, or that the user runs by name. A hook runs something automatically at a set point in Claude Code's lifecycle: a shell command, an HTTP request, an MCP tool call, a prompt to a model, or a subagent. When a rule has to hold every single time, and blocking edits to protected files is a typical case, it belongs in the plugin as a hook rather than a skill. A plugin's hooks go in `hooks/hooks.json` at the plugin root.